**Worked example: growing a research agent on the Claude Platform**

A developer is building an agent that writes a weekly market summary. Five requirements arrive in turn, and each maps to a Claude Platform feature.

**Requirement 1: find sources and compute figures.** The agent has to look things up online, retrieve pages and run calculations. The developer uses Anthropic's built-in tools: web search, web fetch and code execution. These run on Anthropic's infrastructure, so the agent gains abilities beyond the developer's own code.

**Requirement 2: produce every summary the same way.** The team has a fixed procedure for structuring its reports. The developer packages it once as a Skill and reuses it across API calls.

**Requirement 3: work with a third-party project tracker.** The tracker has an MCP server, so the developer connects Claude to it through that server and writes no tool schema.

**Requirement 4: survive long sessions.** A research run goes well past ten turns. Because the context window limits how much Claude can see, the developer turns to context-management patterns, which keep a long-running agent inside the window and affordable as turns accumulate. The Claude Academy course Claude Platform 101 teaches four of them.

**Requirement 5: reconsider who operates the loop.** So far the developer's own code has run the agent loop, the cycle in which Claude acts, observes and decides. The alternative is a managed agent, a sandboxed agent that Anthropic runs. In that arrangement Anthropic runs the loop and reports back through an event stream, and the developer's program consumes those events. Claude Platform 101 covers when to run your own loop and when to hand it to Anthropic.